Priya is a backend developer at a small outdoor-gear retailer, and her manager has asked her to prototype an AI agent that helps customers shop the online catalog. She has never built one and would rather adapt something that already works than design every part on a blank screen.

Anthropic published a starting point for this kind of project. In a changelog entry dated Sep 2, 2026, it announced a working blueprint for building commerce agents with Claude. The stated purpose is to let developers build shopping and merchant agents "from a working reference instead of from nothing." A shopping agent acts for the customer, and a merchant agent acts for the store. Priya's prototype is the first kind, so she can begin from the blueprint's shopping agent. The entry lists the blueprint under the Engineering department and the API account type.